Preserved thinking is a gate between the thinking blocks a developer returns and Claude's use of them. Thinking blocks are the response blocks that hold Claude's reasoning, and in the Messages API an application sends them back from earlier turns so that the reasoning carries forward. The preserved thinking checks determine whether Claude can use those blocks. Changing the system prompt, the tools or earlier messages can make later thinking blocks invalid. The blocks themselves are sent unchanged, including the empty ones.